Marta has just taken over administration of a game studio's Anthropic organization. She finds a federation rule turned on for a workspace she doesn't recognize and wonders when that happened and who did it.

If the link is managed with the `anthropic_federation_rule_workspace` resource of the Anthropic Terraform provider (`anthropics/anthropic`, in public beta), two read-only String attributes address her questions. The `created_at` attribute records when the workspace was enabled for the rule. The `created_by_actor_id` attribute holds the tagged ID of the actor that enabled the workspace for the rule, in the form `user_...` or `svac_...`.

The second answer has a condition: the actor's ID is given only if it is known, so Marta cannot count on always finding it. Both attributes are read-only, so she reads them from the resource and does not set them in the configuration.